**`$ARGUMENTS`, `$0`, and `$1` in skills**

`$ARGUMENTS`, `$0`, and `$1` are substitutions for passing arguments to an Agent Skill, a `SKILL.md` file of instructions that extends Claude. They work for skills in Claude Code and for skills in Claude Agent SDK sessions. Skills also support named arguments and the `${CLAUDE_*}` variables. The Claude Code skills guide explains argument passing, and its full substitution table covers named arguments and those variables.